`read:org_audit` is a read-only scope for Enterprise Admin API keys in Claude Enterprise (claude.ai) organizations. A key that holds it can call every user management `GET` endpoint of the Admin API. That covers members, invites, groups, group members and custom roles, which otherwise fall under the separate `read:members` and `read:rbac_groups` scopes.